**`enableArtifact` in Claude Code project and local settings**

`enableArtifact` can be set to false in a project's `.claude/settings.json` or `.claude/settings.local.json`. Doing so turns off artifacts, the live pages Claude Code publishes to claude.ai, for sessions that load that file:

```json
{
  "enableArtifact": false
}
```

An `"enableArtifact": true` in either file doesn't turn artifacts back on. Honoring the key in project and local settings requires Claude Code v2.1.242 or later.